**Pre-launch checklist: Claude code execution next to your own code-running tools**

Use this list for a Claude API agent, for example on `claude-sonnet-5-6`, that has a client tool able to run code. A client tool is one that your application executes, such as a Bash tool or a custom REPL.

**Count the environments.** Anthropic's code execution tool runs in a sandboxed container. Your tool runs somewhere else, under your control. With both present, Claude works in a multicomputer environment.

**Include the environment you did not declare.** Web search and web fetch turn code execution on automatically. An agent whose tool list shows a shell plus web search has two places to run code, even though no code execution tool was added by hand.

**Test for mix-ups.** Models that support code execution, `claude-sonnet-5-6` among them, can sometimes reach for the wrong tool or assume that a file from one environment exists in the other. Try a task that creates a file with your shell and then asks for analysis of it.

**Separate the environments in the system prompt.** State that nothing is shared between them. This step is especially important when web search or web fetch created the second environment.

**Allow for a delayed result.** When Claude calls your client tool alongside code execution, the response contains the code execution call but not its output. A parser must not treat the missing result as a failure.

**Return your side first.** Execute the client tools and send their `tool_result` blocks. The API supplies the code execution result in a later response, after it has received them.